Reply.io MCP for Claude, the marketplace plugin that connects a Reply.io account to Claude, supports working with Jason AI SDR. Users have three options for a Jason AI SDR draft: approve it, reject it or regenerate it. The plugin also lets them manage playbooks, offers and knowledge bases from Claude, without opening the Reply.io dashboard.